It is tempting to put a list's length bounds on the array type, but that is the wrong place in the Claude Ruby SDK. When a schema for Claude's structured outputs (JSON-schema-shaped responses) needs array-level constraints, they belong to the field declaration: pass `min_items:` and `max_items:` as keywords on `required` or `optional`, never on `Anthropic::ArrayOf` itself. Here a playlist declares between 2 and 6 tracks:

```ruby
class Track < Anthropic::BaseModel
  required :title, String
end

class Playlist < Anthropic::BaseModel
  optional :tracks, Anthropic::ArrayOf[Track], min_items: 2, max_items: 6
end
```